**How to give a Claude Managed Agents agent MCP servers and skills**

These steps apply to the Create Agent endpoint, `POST /v1/agents`, which is in beta and needs `managed-agents-2026-04-01` in the `anthropic-beta` header.

1. Declare each MCP (Model Context Protocol) server in the optional `mcp_servers` array. An entry has three fields: `type`, which is `"url"`; `name`, from 1 to 255 characters; and `url`, the server's endpoint, up to 2048 characters.

2. Keep the names distinct. No two entries in the array may share a name, and the array stops at 20 servers.

3. Add an `mcp_toolset` to the `tools` array for every server you declared. Toolset configurations refer to a server by its `name`. This step is mandatory, because a server that no `mcp_toolset` references is rejected.

4. List skills in the optional `skills` array. Use `type: "anthropic"` for an Anthropic-managed skill and `type: "custom"` for a user-created one, and give each its `skill_id`. For an Anthropic skill such as `"xlsx"`, the ID is 1–64 characters, and you add `version` only when you want to pin one. Without it the agent gets the latest version.

The fragment below shows steps 1, 2 and 4. It is not a complete request, since the `tools` array from step 3 must still reference both `tickets` and `wiki`.

```json
{
  "mcp_servers": [
    {"type": "url", "name": "tickets", "url": "https://tickets.example.com/mcp"},
    {"type": "url", "name": "wiki", "url": "https://wiki.example.com/mcp"}
  ],
  "skills": [
    {"type": "anthropic", "skill_id": "xlsx"},
    {"type": "custom", "skill_id": "<custom-skill-id>"}
  ]
}
```